Claude Console permission to create service accounts, federation issuers and federation rules in your Anthropic organization is a prerequisite for setting up Workload Identity Federation (WIF) for SPIFFE workloads. It is not sufficient alone. You also need a SPIFFE deployment that already issues workload identities, and JWT-SVIDs, the signed JSON Web Token form of those identities, must be available to the workloads that will call the Claude API.